**Q: Our reviewer struck `RegisterAccountExternalStorage` from my policy because it isn't on the "IAM actions for Claude Platform on AWS" page. If it's not listed there, we don't need it, right?**

You still need it. A custom policy for setting up Enterprise Frontier Safeguards (EFS, in beta) must allow these `aws-external-anthropic` actions on `Resource: "*"`, whether or not that page lists them:

- Storage: `RegisterAccountExternalStorage`, `ActivateAccountExternalStorage`, `GetAccountExternalStorage`, `ListAccountExternalStorages`, `UpdateAccountExternalStorage`, `DeregisterAccountExternalStorage`
- Programs: `GetAccountPrograms`
- Workspace policy: `GetAccountWorkspacePolicy`, `UpdateAccountWorkspacePolicy`
- Compliance: `UpdateComplianceSettings`

The IAM actions page does list the other actions you use while adding cloud resources and turning on EFS, such as `AssumeConsole` and `CreateWorkspace`.